Agent Skills through the API, folders of instructions, scripts, and resources that extend Claude, are supported on these models: `claude-fable-5-2`, `claude-mythos-5-2`, `claude-fable-5-1`, `claude-mythos-5-1`, `claude-fable-5`, `claude-mythos-5`, `claude-mythos-preview`, `claude-opus-5-6`, `claude-opus-5-5`, `claude-opus-5`, `claude-sonnet-5-6`, `claude-sonnet-5-5`, `claude-sonnet-5`, `claude-haiku-5-5`, `claude-haiku-4-5-20251001`, `claude-opus-4-8`, `claude-opus-4-7`, `claude-opus-4-6`, `claude-sonnet-4-6`, and `claude-opus-4-5-20251101`. Requests that use Skills also need the code execution tool in their `tools` array.